Signing in to a website may have stalled early in the research preview of Anthropic's proactive work agent, because users had no view of its browsing. They can now follow along, step in whenever they choose, and return control once something like signing or paying is done. Logins saved in 1Password work for sign-in in eligible countries, and a built-in password manager was planned for soon, according to Anthropic in December 2026. By design, neither the browser nor the secure form sees the user's credentials. The agent is Claude Duet.